The `tools` array of a Messages API request can hold `computer_toolset_20260801` together with other tools. Adding more is optional, but Claude models that use the toolset, such as `claude-opus-5-6`, typically work with the text editor tool and the bash tool alongside it. Those two entries each carry a `name`, while the toolset entry consists of `type` alone. In the Python SDK the argument looks like this:

```python
tools=[
    {"type": "computer_toolset_20260801"},
    {"type": "text_editor_20250728", "name": "str_replace_based_edit_tool"},
    {"type": "bash_20250124", "name": "bash"},
],
```